**Q: If I disable someone in Entra, how long can the local Microsoft 365 connector in Claude Desktop on 3P keep reading their data? I left the entry at its defaults.**

Access ends within minutes, provided the device runs Claude Desktop 1.49585.0 or later. The entry's `continuousAccessEvaluation` field defaults to `enabled`, so the connector requests Microsoft Graph tokens that support Continuous Access Evaluation. Such tokens live up to about 28 hours, but they stop working within minutes once an administrator disables the account or revokes the user's sessions in Entra.

They also stop working when used from outside your network, if your tenant enforces an IP named-location or Global Secure Access compliant-network Conditional Access policy. Earlier app versions ignore the field and use one-hour tokens, which stay valid until they expire.